**Design note: what one eval result record holds for hill-climbing**

This note covers the per-case output of an eval runner that feeds the `/claude-api hillclimb` flow. That flow repeatedly runs a fixed eval against a Claude-powered app, reads the failures, changes the codebase and runs the eval again.

*Fields.* A run that emits only an aggregate score is insufficient. For every case, the runner persists four things:

| Field | Contents |
|---|---|
| Transcript | The full transcript of the case |
| `model` | The model that handled the case |
| `usage` | Input, output and cache token counts |
| Grade dict | The grader's result for the case |

*One call, one record.* The transcript and the grade must describe the same model call. A design with a scoring pass plus a separate pass that re-runs the model to capture transcripts is rejected, because the sample that was graded would not be the sample that someone later reads.

*Retried cases.* A runner that retries failures has several attempts for one case, so it has to be clear whose grade, transcript and `usage` end up in the record. The default scoring rule is strict per attempt: if the case failed first and passed only on a retry, it is counted as a fail. The person who owns the eval can choose a different rule, but that has to be a deliberate decision.

*Cost.* Retry attempts belong in the eval's cost accounting. A runner that keeps only the final attempt's `usage` and drops the rest absorbs the retries silently, and the reported cost then leaves out calls that were made.